Fatima, a researcher who scripts her experiments in Vim, turned on Vim mode for the Claude Code prompt. She entered INSERT mode, typed the first line of a three-part request, and pressed Enter to start the second line. The half-written message went straight to Claude.

Here Claude Code's Vim mode departs from standard Vim: pressing Enter in INSERT mode still submits the prompt. To add a newline without sending anything, Fatima has two options:

- Switch to NORMAL mode and use `o` or `O`.
- Press Ctrl+J, which works in every terminal with no setup.

For her three-part request, she types the first line, presses Ctrl+J, types the second, presses Ctrl+J again, and finishes the third. Only then does she press Enter, which sends the whole message at once.